**Typical jobs for dynamic workflows**

Dynamic workflows, the Claude Managed Agents (beta) feature in which an agent writes a multi-agent program that the server runs in the background, suit work made of many pieces:

- reviewing hundreds of documents
- cross-checking many sources
- repeating the same step across many items

A roster, the coordinator's list of agents to delegate to, can run only so many pieces at once. Past that point a workflow run finishes them without batching. The price is tokens for every agent in the run, which is why the session needs a budget.